**Q: My tool definition came back inside a Claude API compaction block, but `cache_control` is gone from it. Is something broken, and should I put it back in?**

Nothing is broken, and you should leave the object as it is. Under the Claude API's compact-2026-09-04 beta, a `compaction` block (a summary that stands in for earlier messages) can report a tool by value in `tool_changes` through a `tool_definition` object. Its `definition` field is the tool's definition as it was sent, in the form of a `tools` entry but without `cache_control`. Send it back unchanged with the block.

```json
{
  "type": "tool_definition",
  "definition": {
    "name": "get_weather",
    "input_schema": {
      "type": "object",
      "properties": {"city": {"type": "string"}},
      "required": ["city"]
    }
  }
}
```